`ANTHROPIC_API_KEY` takes priority over a customer's OAuth access token in two kinds of client used with Linked billing, part of the Claude Platform OAuth beta. In Linked billing, each linked customer has an access token that can bill only that customer. If the API key variable is set in the same process, the `ant` CLI transmits the key and leaves the token out. An Anthropic SDK client that picks up the token from the `ANTHROPIC_AUTH_TOKEN` environment variable does the same.